A bot can drop out of a Zoom meeting without having asked to leave. For that case the meeting-bots guide in the partner-built Zoom plugin (anthropics/knowledge-work-plugins) watches for two status values, `MEETING_STATUS_ENDED` and `MEETING_STATUS_FAILED`. Either one triggers `cleanup()`, and `scheduleReconnect()` follows only if the bot is set to reconnect. The check lives inside the Meeting SDK status callback, `onMeetingStatusChanged`.

```cpp
// inside onMeetingStatusChanged(MeetingStatus status, int iResult)
if (status == MEETING_STATUS_ENDED || status == MEETING_STATUS_FAILED) {
    cleanup();
    // Optionally reconnect
    if (shouldReconnect) {
        scheduleReconnect();
    }
}
```